# The life of a workflow run in Claude Managed Agents

A workflow run is background work that a session's agent starts. In Claude Managed Agents (beta header `managed-agents-2026-04-01`), clients follow it through the `workflow_run.*` events on the session stream, `GET /v1/sessions/{session_id}/events/stream`. The order of these events follows a few firm rules.

**Boundaries.** Two events occur exactly once per run. `BetaManagedAgentsWorkflowRunCreatedEvent` precedes all of the run's other `workflow_run.*` events, and `workflow_run.status_ended` is the last of them.

**Activity.** Between those boundaries the run moves between two states. `workflow_run.status_running` appears when execution starts and again on every resume from idle. `workflow_run.status_idle` appears every time the run goes idle, whatever the cause. Neither end of the sequence has to be running. A run can start idle, in which case the idle event comes first. It can also end while idle, and then no running event separates that idle event from `workflow_run.status_ended`.

**Phases.** A run's plan passes through phases. `workflow_run.phase_started` marks entry into one. Each such event is matched by one `BetaManagedAgentsWorkflowRunPhaseEndedEvent`, emitted before `workflow_run.status_ended`, either because the plan left the phase or because the end of the run closed it. The phase ended event reports neither whether the phase's work was finished nor why the plan left.

**Errors.** `BetaManagedAgentsWorkflowRunErrorEvent` has two causes: a run met an error, or an error kept a run from being created. When a run ends with a `result.type` of `error`, the error event is emitted ahead of `workflow_run.status_ended`, and both carry the same `error`.